**Worked example: three people who want computer use in Claude Code**

Computer use in Claude Code, which Anthropic announced as a beta on December 4, 2026 for eligible Team and Enterprise organizations in a gradual rollout, lets a user direct Claude to click and type in desktop apps the user approves. The three illustrative cases below assume organizations that the rollout has reached.

**A developer on a Mac, Team plan, default settings.** Computer use is off by default, so it is off for her organization. An Owner or Primary Owner turns it on in Organization settings > Capabilities. After that, she can work from the terminal or from the Code tab in Claude Desktop, since Anthropic lists both for Mac.

**An engineer on Windows, Enterprise plan, computer use already on.** His organization has nothing more to enable, because Anthropic says no additional setting is needed for Claude Code once computer use is on for the organization. His entry point is the Code tab in Claude Desktop, which supports Windows as well as Mac. Anthropic lists the terminal option for Mac.

**A Primary Owner asked to make the feature available.** She first checks the current state. If computer use is still off, her role is one of the two named for enabling it, and the place to do it is Organization settings > Capabilities. If it is already on, Claude Code needs no further change from her.

In every case, the apps Claude clicks and types in are the ones the user has approved.